A security reviewer named Femi has to explain to colleagues what they gain by being selective about which Model Context Protocol (MCP) clients receive long-lasting credentials. His colleagues see only extra login prompts.

MCP SEP-2207 (OIDC-Flavored Refresh Token Guidance, created 2026-02-04, Final) lists two security benefits that he can cite. The first is reduced token leakage risk. Not issuing refresh tokens to clients that don't advertise support lowers the risk of long-lived tokens being stored insecurely. Clients advertise support by including `refresh_token` in their `grant_types` metadata. The second is defense in depth, because a risk-based assessment step gives Authorization Servers flexibility to implement additional security controls.

Femi should add the caveat that client metadata is self-reported and may not be sufficient alone. He should also note that the SEP is a historical record, with authoritative requirements in the current MCP specification.